**Q: I expected to find Anthropic's account in the key policy after deploying the EFS setup file, but it isn't there. Did the deployment miss something?**

Nothing is missing. The setup file for customer-owned storage in Enterprise Frontier Safeguards (EFS, in beta) creates a KMS key whose policy names neither Anthropic nor the IAM roles. Your own account administers the key. Anthropic works in Amazon S3 and AWS KMS as the IAM roles that it assumes.

When you check the deployment, expect a single-region key in the same AWS account and the same region as the bucket, with rotation turned on. This key is the bucket's default encryption key. If you build the resources with your own tooling, match these settings.